**How do I stream a reply from Claude in TypeScript?**

*I can send a message to the Claude API, but I want the output piece by piece. What's the call?*

Use `client.messages.stream()` from the Claude API TypeScript SDK. It takes `model`, `max_tokens` and `messages`, starts a streaming request, and returns a stream that you consume with `for await`. Each pass through the loop gives you one event object, and `event.type` tells you what kind of event it is.

```typescript
import Anthropic from "@anthropic-ai/sdk";

const client = new Anthropic();

const stream = client.messages.stream({
  model: "claude-opus-5-6",
  max_tokens: 64000,
  messages: [{ role: "user", content: "Write a story" }],
});

for await (const event of stream) {
  console.log(event.type);
}
```

This example targets Claude Opus 5.6 with a limit of 64000 tokens. Replace the logging line with your own event handling.